A junior developer is assigned a vulnerability from a scan and needs to understand it well enough to fix it. Reports from the Claude Security plugin for Claude Code give each finding a heading in this form:

```markdown
### F1 — <title> (HIGH, confidence medium)
```

**Impact** comes first because it decides priority. **Where** gives the file:line, function and CWE id. **Link to the change** appears only in changes or commit scans. **What** names the untrusted source, the dangerous operation, and why nothing in between stops it. **Exploit scenario** is a concrete walk-through of what the attacker sends, what happens and what they get. **Preconditions** lists what must be true, such as authentication or a non-default config. **Fix** targets "the root cause at the sink, not a patch at one caller." **Verification** reports how many of three lens verifiers confirmed it, written as `<n>/3`.